An operations analyst has added the Apify plugin to Claude and sees five skills with similar-looking names. He has a scraping task today and an automation task tomorrow, and he is unsure which skill suits which job.

The plugin includes an agent, named `apify`, for this kind of sorting. It is an agent for web scraping, automation and Actor development, where Actors are Apify's serverless cloud programs. According to the plugin's listing, the agent "Routes user requests to the appropriate skill or MCP tool based on intent."

The routing depends on what the request is trying to achieve, and the destination can be either a skill or an MCP tool. The plugin's skills are `apify-actor-development`, `apify-actorization`, `apify-generate-output-schema`, `apify-sdk-integration` and `apify-ultimate-scraper`. Both of the analyst's tasks, scraping and automation, are within the areas that the `apify` agent handles.